A solar installer's quoting service receives schema-shaped JSON from a Claude Mythos model. The company uses Enterprise Frontier Safeguards zero data retention (EFS ZDR, in beta) and has just started using an encryption key that it manages itself. Since then, the schema feature has been unavailable, though nobody touched the request code.

The cause is a specific combination on the Claude API. Under EFS ZDR, a customer-managed key turns off structured outputs with Claude Fable and Claude Mythos models. The developer can confirm it with three checks: the organization is under EFS ZDR, it uses a customer-managed key, and the request names a model from one of those two families.

Apart from this exception, structured outputs on `/v1/messages` is rated "Yes (qualified)" for both Legacy and EFS ZDR. Prompts and outputs are not stored, and only the JSON schema is cached, for up to 24 hours since last use.